# Review Notes: A Compliance Review Agent Built in the Freeform Breakout

**Context.** A participant in the Freeform ("Build Your Own") breakout of Anthropic's `agent-sdk-workshop` repository asked for feedback on their `config.py`. They are building the compliance review agent, one of the project ideas that the breakout suggests. Their last several runs each swapped components, while the system prompt stayed at its first draft.

**Comment 1: The component choice is fine.** You enabled the `knowledge` tool category and the `verifier` sub-agent. That is the pairing suggested for an agent that checks documents against policy, so I would keep it as it is.

**Comment 2: Move your effort to the prompt.** Freeform's guidance is to iterate on the prompt more than on the components. Component selection settles quickly in most cases, and what remains is prompt tuning. Your recent runs went the other way around.

**Comment 3: Borrow patterns.** You had to write this system prompt from scratch, but you can still learn from existing ones. Read the configs of the other breakouts, and their system prompts especially, for patterns that you can adapt.

**Comment 4: One of three jobs is still open.** Freeform gives more freedom at the price of more work. The participant picks tool categories and sub-agents, writes the system prompt, and provides data. You have finished the first job and started the second. For the third, either copy mock data from another breakout or write your own.